**Claude connector message: "This corporate identity belongs to an Enterprise that manages access through their own Claude account"**

This message can appear when connecting a service to Claude through a connector. It means the service account uses an email address on a domain that an Enterprise organization has verified, and that organization restricts connections to its own Claude accounts. To proceed, sign in to the organization's Claude account and connect the service there. A person without a Claude account in that organization should contact their admin for access.